Claude's email address is the first thing to create when giving Claude Tag (Claude in Slack channels) accounts in other tools. It is a new user made in the company's email admin console, the same way a mailbox is created for a new hire. Any address works, for example `claude@yourcompany.example.com`. Every tool invitation and verification email for Claude lands in that inbox, and Claude keeps the one address for every tool.